A program manager had spent weeks debating which single stage of software work should get an AI pilot first: planning, writing code or testing. The committee could not agree.

Anthropic's 2026 State of AI Agents Report argues the choice matters less than the committee assumed. Organizations reported time gains at almost the same rate in code generation, research and documentation, and review and testing (59% each) and planning and ideation (58%). The report says that near-even spread makes success less about picking the "right" use case and more about systematic adoption. It also argues that integrating AI agents across the full development process compounds the gains, turning what might be a 10-15% improvement in coding speed into meaningful acceleration of entire project timelines.